Leila wants a company script to run around Claude's actions on every engineer's machine, along with a shared status line. It works on most laptops, but not on one belonging to a recent transfer from another organization.

Claude Code applies `hooks` and `statusLine` from the JSON on the Enterprise Admin Console's **Claude Code** page with any value that `managed-settings.json` takes. Both run commands, require Claude Code 2.1.336 or later, and apply only on a computer that accepts the organization's commands. A computer whose managed settings name the organization in `forceLoginOrgUUID` accepts them. Any other computer accepts them in a user account if no other organization's commands ran there in the last 30 days.

Leila can also set `allowManagedHooksOnly`, `disableAllHooks`, and switches such as `disableWorkflows`, `disableBundledSkills`, `disableSkillShellExecution`, and `disableClaudeAiConnectors`. Claude Code applies these when they are `true`.